**Avoiding deprecated Stripe APIs while building with Claude**

Staying off deprecated APIs and keeping to Stripe's recommended patterns are two goals for anyone implementing a checkout flow, a subscription, a webhook or a Connect platform. Help with both goals, plus best-practices advice on each of those four kinds of implementation, is what the claude.com marketplace listing attributes to the Stripe plugin for Claude.